**A short path that points somewhere new**

Lena, a release engineer, has a Claude Agent SDK agent that works on different client projects, and she sets a different working folder for each run. The agent's extras loaded on Monday's project and were missing on Tuesday's, although the configuration line was identical: `"./plugins/my-plugin"`.

The cause is how the Agent SDK resolves plugin paths. A plugin is a local directory of skills, agents, hooks or MCP servers, and its path in the `plugins` option can take two forms. A relative path such as `"./plugins/my-plugin"` is resolved relative to the `cwd` option, so it names a different location when `cwd` changes. An absolute path such as `"/home/user/plugins/my-plugin"` is a full file system path. Lena's plugin lives in one fixed place, so her TypeScript `options` object uses the absolute form:

```typescript
options: {
  plugins: [{ type: "local", path: "/home/user/plugins/my-plugin" }]
}
```